Marco wants one agent that keeps notes across sessions, reasons before answering, and trims its own history in long runs. He wonders whether that takes three separate integrations.

One Claude API call can combine the memory tool, extended thinking and context editing, which automatically clears old content. The Claude Cookbook tutorial for Claude Sonnet 4.6, dated May 22, 2025, showed this pattern in the Python SDK. It described memory and context management as in beta and the `context-management-2025-06-27` beta flag as required.

```python
response = client.beta.messages.create(
    betas=["context-management-2025-06-27"],
    model="claude-sonnet-4-6",
    messages=messages,
    tools=[{"type": "memory_20250818", "name": "memory"}],
    thinking={"type": "enabled", "budget_tokens": 10000},
    context_management={
        "edits": [
            {"type": "clear_thinking_20251015",
             "keep": {"type": "thinking_turns", "value": 1}},
            {"type": "clear_tool_uses_20250919",
             "trigger": {"type": "input_tokens", "value": 35000},
             "keep": {"type": "tool_uses", "value": 5}},
        ]
    },
    max_tokens=MAX_TOKENS,
)
```

Marco sets `MAX_TOKENS` himself and keeps the thinking edit first in the list.